An infrastructure engineer is asked to sign off on an agent that can run shell commands and will browse attacker-controlled sites. He wants to know what happens to internal systems if an attacker gains control of it.

Outtake confronted this with the Recon Agent, its cyber investigator built on Claude. The team gave it a file system and bash and sends it into adversarial environments. Jack Hayford, Outtake's agent platform engineering lead, said in Anthropic's July 22, 2026 article that the most important problem was building "a sort of blastbox where you could try to hide your agent from sensitive internals without actually hindering it."

The approach assumes the agent might get hijacked, so the surrounding system is engineered to contain the damage. There is a caveat for the engineer's other projects: security differs from agent to agent depending on purpose, and not all agents are blastbox candidates.